When a Claude Enterprise team wants to script role-based access control, spend limits or enterprise analytics, the person to ask is the organization's primary owner, and the thing to ask for is not an `sk-ant-admin` key. The owner creates a scoped key in claude.ai whose scopes match the calls, such as `read:members` for reading custom roles. That key is used with `client.beta.organization`'s `.rbac_groups`, `.rbac_roles`, `.spend_limits` and `.analytics` in current SDK releases. A Console admin credential is usable here only for organizations in an early-access preview, to set, read, list and delete organization and workspace spend limits.